Stopping a background job is the application's responsibility when it uses async tools on the Claude Messages API. A build or test run that was reported to Claude as `running` keeps going until the application's own code halts it. Ending a call early therefore takes two separate actions: halt the work itself, and tell Claude that the call is over. Only the second is done by the `tool_result` with the status `failed`.